The resumption token of Resumable Messages is opaque. The Messages API returns it when it pauses a long Claude response, and the client sends it back with the complete blocks so that the turn continues from where it stopped. Holding the token does not reveal the output in it, since its holder can't read that output. Resumable Messages are in beta and require the `resumption-2026-10-08` beta header.